**A 400 error after changing only the executor model**

Suppose a request ran a Claude Opus 5 executor with a Claude Fable 5.1 advisor, which is a valid pairing, as is Claude Opus 5 advising itself. Changing only the executor to `claude-fable-5-2` makes that request fail with a 400 error. The cause is the pairing rule of the advisor tool (beta), the Claude Platform feature in which one model, the executor, gets advice from a second model. Claude Fable 5.2 executors work only with Claude Fable 5.2 or Claude Mythos 5.2 advisors. The fix is to update the advisor's `model` as well, to `claude-fable-5-2` or `claude-mythos-5-2`.